**Containing a single compromised credential**

If one credential is compromised, the harm depends on what it covers and how long it lasts. Claude Code keeps both small for the link between its web interface and a process running on a user's own machine. Several credentials share the work, every one restricted to a particular purpose, short-lived and expiring on its own schedule. Limiting the blast radius of one compromise is the reason that Remote Control connections are built this way.